**How an MCP client learns an authorization server's endpoints**

Knowing the authorization server's URL is not enough for an MCP client, which also has to learn that server's endpoints. The 2026-07-28 Model Context Protocol (MCP) specification has the client send GETs to OAuth 2.0 and OpenID Connect well-known addresses in a fixed sequence. With the issuer `https://auth.example.com/tenant1`, it tries:

1. `https://auth.example.com/.well-known/oauth-authorization-server/tenant1`
2. `https://auth.example.com/.well-known/openid-configuration/tenant1`
3. `https://auth.example.com/tenant1/.well-known/openid-configuration`

The document that comes back is the authorization server metadata, usable only if its `issuer` value is identical to that issuer.